**Q: My agent is modeled on the Claude Cookbook chief of staff example. Am I stuck with Bash, Read, Write and the other built-in tools, or can it reach outside systems?**

You aren't limited to the built-in tools. Model Context Protocol (MCP) servers connect agents built with the Claude Agent SDK to external services, custom integrations and external data sources, which extends their capabilities beyond what is built in.

The chief of staff notebook, written in Python and published September 12, 2025, doesn't set up MCP itself. Its final run relies on built-in tools such as Glob, Read, Bash and Write, plus delegation to a subagent. MCP is the topic of the next notebook in the series, the observability agent, which covers extending agents with custom integrations and external data sources.